**Q: What does the event loop code look like in a Zoom Video SDK Linux bot, and does it block my main thread?**

It does block. In the Zoom plugin's Linux session-join example, `g_main_loop_run` holds the calling thread until the loop is quit, and SDK events are dispatched on that same thread. The full sequence creates the GLib loop, adds a timeout callback that is handed the bot's delegate (its event listener object), runs the loop, and releases it afterwards:

```cpp
g_loop = g_main_loop_new(NULL, FALSE);
g_timeout_add(100, glib_timeout_callback, delegate);
g_main_loop_run(g_loop);  // Blocks here, SDK events dispatch on this thread
g_main_loop_unref(g_loop);
```

Cleanup code placed after these lines runs once the loop has ended.